After extracting the self-hosted Claude Managed Agents archive, an operator meets several YAML files, but the server reads its settings from only one. To learn what the common keys mean, read the annotations in the top-level `cma-server.example.yaml`. To change a setting on Kubernetes, open your Helm values file and edit the YAML under the server chart's `server.config` value. To change a setting on Docker Compose, look next to `docker-compose.yml` and edit `compose.config.yaml`.